**Worked example: scopes for a Zoom Phone call history tool**

A developer is building a tool that works with a user's Zoom Phone calls and looks up each endpoint in the granular OAuth scopes reference of the Zoom plugin (anthropics/knowledge-work-plugins). The tool has four features.

*Showing and syncing calls.* Get user's call history, Get user's call logs, Sync user's call history and Sync user's call logs each list three scopes:

```
phone:read:list_call_logs
phone:read:list_call_logs:admin
phone:read:list_call_logs:master
```

If the tool later calls Get account's call history or Get account's call logs, only the second and third lines are listed for those endpoints.

*Displaying the AI summary.* Get User AI Call Summary Detail has its own scope name, offered as `phone:read:ai_call_summary`, `phone:read:ai_call_summary:admin` or `phone:read:ai_call_summary:master`.

*Removing calls.* Delete a user's call log and Delete a user's call history have identical entries: `phone:delete:call_log`, `phone:delete:call_log:admin` and `phone:delete:call_log:master`.

*Adding a client code.* Although their names begin with "Add", the endpoints Add a client code to a call history and Add a client code to a call log use an update scope. The reference gives `phone:update:call_log:admin` or `phone:update:call_log:master` for both.

The developer's result is that the first three features each have a listed scope with no suffix (`phone:read:list_call_logs`, `phone:read:ai_call_summary` and `phone:delete:call_log`), while the client code feature is listed only with the `:admin` and `:master` forms of `phone:update:call_log`.